In a multi-request conversation on the Claude Messages API, a developer may wonder whether blocks containing only status lines can be edited, and whether they cost less. The blocks should be sent back unchanged, following the usual rules for returning `thinking` blocks, and the request that generated them is billed for the full thinking tokens. That is how thinking titles work: the beta feature (`display: "titles"`, header `thinking-display-titles-2026-12-01`) changes what a block displays while it behaves like any other `thinking` block.